**Design tokens for Claude Code artifacts**

Design tokens are the named color, typography, and spacing values that a design system reuses. Recording them where Claude can find them, such as the project's CLAUDE.md or a theme file in the repository, keeps Claude Code artifacts (interactive pages published to claude.ai, on Pro, Max, Ultra, Team, and Enterprise plans) consistent with your product's branding. The heading and format below are only an example; any clear list of colors, fonts, and spacing works.

```markdown
## Design system

- Colors: primary #1a4d8f, accent #f59e0b, surface #f8fafc
- Typography: Inter for body, JetBrains Mono for code
- Spacing: 8px scale, 6px border radius
```